**Two kinds of work, two Claude products**

Embedded workflows that run without a human at every step have different needs from everyday employee knowledge work, and per-seat licenses don't make economic sense for engineering-driven workloads, where usage-based pricing fits. Jamf divided its setup along that line on purpose, according to Anthropic's case study. Staff knowledge work goes through the governed interface of Claude Enterprise, while developer-controlled API access for automation goes through Claude on Amazon Bedrock.